A conversation with Claude Fable 5.2 has grown long, and the application needs it smaller. Shortening old tool results in client code is the wrong move on this or any model with preserved thinking. The reduction should come from a mechanism that the Claude API does not treat as rewriting a tool result, and that is server-side compaction; server-side context editing is treated the same way. Failures remain possible, since any turns retained after the summary follow separate rules about when their thinking is sent back or removed.